**Closing a call doesn't cancel the client's code**

A call closure happens on the Claude Managed Agents (beta) server, for example at an interrupt, in sessions with async tools, where the agent works while tool calls are open. If the client is running the tool at that moment, its code continues. A self-hosted worker can also still run the call. Whatever result the client sends for the closed call is ignored, so the client should watch for the error result that the server writes for it.